**Who has to remove an OAuth redirect that Claude Code rejects**

A redirect on an MCP server's OAuth endpoint has to be removed or corrected by the party running the address that issued it, for example the operator of the MCP server. Claude Code identifies that address by listing it first in its message, whichever of the two wordings appears. Once the redirect is dealt with, retry through `/mcp`. The message in question is `Stopped an OAuth request`, shown here with `https://auth.example.com` as the redirecting address:

```text
Stopped an OAuth request, which can hold secrets: https://auth.example.com redirected it to https://other.example.com. Ask the owner of https://auth.example.com to remove that redirect.
```